`building-blocks` is a folder in Anthropic's `anthropics/cwc-workshops` GitHub repository, which collects materials from Anthropic-run Code with Claude workshops. The folder holds a code-along of six short programs, each covering one Claude developer platform feature. In session order, they are code execution with the Files API, programmatic tool calling, tool search, the advisor tool, effort, and the memory tool with context editing. The materials are not maintained, and contributions are not accepted.